When a later Terraform apply for Enterprise Frontier Safeguards (beta) customer-owned storage fails at the Amazon S3 bucket, lost state can be the cause. Recovery means either restoring the state or bringing the resources back in with `terraform import`. The state is stored locally because the setup file from the Claude Console defines no backend block. Avoid the failure by preserving the entire folder where you applied the file, including `terraform.tfstate`, the `.terraform/` directory, and `.terraform.lock.hcl`.